MakeBox Telegram Bot MCP is a plugin in the Claude marketplace, made by MakeBox AI. According to its listing, it connects Telegram bots to Claude "for safe drafting and publishing." Setup begins outside Claude: users are directed to tg.makebox.ai, where they set up their bot and their plan. The plugin's marketplace page is claude.com/marketplace/plugins/makebox-telegram-bot-mcp, which carries an Add to Claude link.